**Q: As far as I can tell, the claude-agent-sdk-python release setup has no PyPI token stored as a secret. Is that accurate, and which secrets does it need?**

Your reading is accurate. Publishing the Claude Agent SDK for Python to PyPI needs no secret, because the project uses PyPI trusted publishing. Releasing does require two other secrets:

| Secret | Used for |
|---|---|
| `ANTHROPIC_API_KEY` | Changelog generation and e2e (end-to-end) tests |
| `DEPLOY_KEY` | SSH key for direct pushes to `main` |

The release workflow `build-and-publish.yml` generates a changelog entry using Claude and pushes to `main`, which are the steps that match these two secrets.